Every ID has been double-checked, yet a museum's audio-guide script generator on Azure App Service still gets `401` `Authentication failed` when it trades its Azure identity for Claude API access. Decoding the token shows an expiry about a day after issue. Azure managed identity tokens carry up to 24 hours between `iat` and `exp`, and a Workload Identity Federation (WIF) issuer rejects tokens that live longer than its `max_jwt_lifetime_seconds`. Both the `7500` set by the **Connect workload** wizard's **Microsoft Entra** tile and the 1-hour default are too short. The wizard has no field for this value during creation. The developer finishes it, opens the **Issuers** tab of the Claude Console's Workload identity page, edits the issuer, and sets `86400`; the Admin API can make the same update. A leaked Entra token then stays exchangeable longer; after a leak, disable the federation rule.